# Four shortcuts that damage an eval hill-climb

Improving a Claude-powered app through repeated rounds against a fixed eval invites shortcuts. Each of the following sounds reasonable and costs something.

**"Re-scoring the existing output is enough for a control."**
A no-change control is the app without the candidate change, scored alongside the candidate. Some apps have a stochastic build between the lever being changed and the score, such as an artifact that is generated first and evaluated afterwards. In that case the control must re-run the build. Re-running the scorer alone leaves the build's variance unmeasured.

**"Any improvement over the control is worth keeping."**
The control re-run also estimates the same-environment flip rate, the rate at which results change when nothing else has, and it adds no cost to do so. That is a noise floor. The keep gate, the margin a change must clear to stay, should not be set inside it.

**"A quick look at a transcript from the main session is harmless."**
The outer session that runs the loop does not read transcripts, and it sees only scores when choosing changes. Proposals come from an analyzer subagent that is shown train data alone. This separation guarantees that nothing from the held-out test set leaks into a proposed change.

**"Binary content can always be replaced with a stub."**
A trace may carry a bare placeholder like this:

```
<[binary: 12kB]>
```

It is acceptable only when the payload isn't worth keeping. Otherwise the image or binary is written to a sidecar file and referenced from the trace, where the analyzer can still open it.